**`client.beta.memory_stores`: create, retrieve, update, list**

`client.beta.memory_stores` is the beta memory store resource in the Anthropic Python SDK. `create(**params)` maps to POST /v1/memory_stores, `retrieve(memory_store_id)` to GET /v1/memory_stores/{memory_store_id}, and `update(memory_store_id, **params)` to POST /v1/memory_stores/{memory_store_id}; each returns a `BetaManagedAgentsMemoryStore`. `list(**params)` maps to GET /v1/memory_stores and returns `SyncPageCursor[BetaManagedAgentsMemoryStore]`. Below, `client` is an SDK client and `params` contains keyword arguments.

```python
store = client.beta.memory_stores.create(**params)
store = client.beta.memory_stores.retrieve(memory_store_id)
store = client.beta.memory_stores.update(memory_store_id, **params)
stores = client.beta.memory_stores.list(**params)
```